Given an open archive in `files`, the Anthropic Python SDK method `client.organization.plugins.create()` uploads a new plugin through the Plugins API (Claude Enterprise only, `write:plugins` scope). The returned object has `id` and `served_version_id`. Automated uploads need care, because the SDK can send a failed upload again by itself.

```python
import anthropic

client = anthropic.Anthropic()

with open("dist/sales-toolkit.zip", "rb") as archive:
    plugin = client.organization.plugins.create(
        files=[archive],
        release_notes="First release",
    )

print(f"id: {plugin.id}")
print(f"served_version_id: {plugin.served_version_id}")
```